Underwriting by AIG Assist, the tool that AIG began building with Anthropic on the Claude 2.0 model, changes where an underwriter's review starts. According to Anthropic's case study on AIG, underwriters can now open each review with a curated risk summary and a full audit trail, both generated by Claude. Previously, the company's underwriters spent weeks gathering data before they started on a risk summary.